A new volunteer at a food bank is unsure where her words belong in the group's chat. She has an answer to one person's question, news of a schedule change, and a follow-up to last week's discussion about storage. The slack-messaging skill, included in the partner-built Slack plugin of the anthropics/knowledge-work-plugins repository, sorts these cases in its thread versus channel etiquette.

Her answer responds to a specific message, so it goes in a thread under that message, which keeps the main channel clean. The schedule change is an announcement, and the skill says to post in the channel, not a thread, when starting a new topic, making an announcement or asking the whole group a question. The storage follow-up continues an existing conversation, so she should find and reply to the original message instead of starting a new thread.